zoomapps-advancedsample-react, zoomapps-customlayout-js, zoomapps-texteditor-vuejs and zoomapps-serverless-vuejs are official Zoom Apps sample repositories that lag behind the recommended `@zoom/appssdk` version, according to the Zoom plugin's zoom-apps-sdk migration guide.

| Repository | SDK version | Status | Notes |
|---|---|---|---|
| zoomapps-advancedsample-react | 0.16.0 | Outdated | Works but update recommended |
| zoomapps-customlayout-js | ^0.16.8 | Outdated | Layers API may differ |
| zoomapps-texteditor-vuejs | ^0.16.7 | Outdated | Y.js pattern still valid |
| zoomapps-serverless-vuejs | ^0.16.21 | Slightly outdated | Firebase pattern still valid |